**Q: Can I survey only Sales and Support about how they use Claude, or does it go to the whole company?**

You can limit it. When you create a survey under Analytics > Surveys, the audience is either all members or one or more groups. Groups are the way to target a department or team, so select the group that corresponds to Sales and the one that corresponds to Support; picking several is allowed. Clicking "Manage groups" at that step takes you to your organization's group settings. Surveys are in beta for Claude Enterprise plans, and organizations that use customer-managed encryption keys (CMEK) can't use them while the beta lasts.